A clinic director is reviewing tools before the new semester. Her concern is that a tired student will see a tidy list of statutes and paste it into a client letter as if it had been checked.

The research-start skill in the legal-clinic plugin of Anthropic's claude-for-legal repository puts the warning at the very top of its output. The roadmap opens with a banner:

```
RESEARCH ROADMAP — LEADS, NOT AUTHORITIES
Nothing below is a verified citation. Every statute, every case area,
every search term is a starting point for YOUR research. You verify
currency, applicability, and accuracy. You find the actual cases.
If something below turns out to be wrong or outdated, that's expected —
this is a map of where to look, not a substitute for looking.
```

The banner assigns verification and case-finding to the student. It also says in advance that wrong or outdated items are expected.